`purchase-research` is a shopping flow that `/add-commerce-flow`, a command in the commerce-builder Claude Code plugin (anthropics/commerce-agents), can add to an existing agent. Its starter eval cases pin four behaviors. There is at most one intake turn. Criteria follow a `search_policies` read, checked with `calls_tool`; in this flow `search_policies` supplies buying guides. A research turn writes nothing, checked with `never_calls` on the cart tools. Guide sources name retrieved material only.